**Checking for changes when a commit comes out empty**

An empty commit points to a repository with nothing in it to commit. To check, run `git status` and see whether any changes exist, either staged or unstaged:

```bash
git status
```

If there are none, some staged or unstaged changes have to be made first. This is the diagnosis and remedy that the README of Anthropic's Commit Commands Plugin for Claude Code gives for its `/commit` slash command, under the troubleshooting heading "`/commit` creates empty commit".